Omar maintains a reporting script for a translation agency that keeps an agent's memories in a memory store on Anthropic's beta API. The script reads who made each past change and matches that ID against a list of current accounts. For one old change it finds no match and crashes, and Omar wonders whether the record is corrupt.

A missing match does not have to mean corruption. The value he reads is a `BetaManagedAgentsActor`, the beta API type that identifies who performed an operation. It is recorded when the operation happens and is not updated afterwards. As a result, its ID may refer to a user, service account, API key or session that has since been deleted.

Omar changes the script to treat an unmatched ID as an expected case. It prints the recorded ID as it stands and continues with the next change.